**What `AssumeConsole` exposes despite tight IAM policies**

`AssumeConsole` signs a principal in to the Claude Console for Claude Platform on AWS, where some pages bypass IAM action checks. On those pages, both Claude Console roles, Admin and Developer, can view usage, cost, and rate limits for the whole organization, regardless of what the principal's IAM policies allow. Admin goes further: it can see request metadata on the **Logs** page and change settings outside IAM, including spend limits for the organization and for each workspace.